The lbo-model skill, from the model-builder plugin in Anthropic's anthropics/financial-services repository, makes looking for an attached template file the first step of any LBO (Leveraged Buyout) model. When a file such as `LBO_Model.xlsx` is provided, the skill instructs Claude to copy it, keep its structure exactly, and populate it with the user's data. Building from scratch is ruled out, and so is inventing a new layout. The rule still applies when the template seems complex or has more features than the task needs; in that case Claude is told to copy it and adapt it to the user's requirements.